Nearly 280 million installs and 1 million published items were the adoption totals Anthropic reported as of September 2026. The figures count folders that package domain expertise and procedural knowledge around a SKILL.md file for agents to load when a task calls for them. Those folders follow the open standard known as Agent Skills.